A platform engineer at a travel startup wants a replay viewer for Cowork sessions with three panels: what Claude was reasoning, which tools it had available, and what was said. She has pulled dozens of transcripts, and two of the panels stay blank.

The Compliance API's local session messages endpoint, `/v1/compliance/apps/sessions/local/{session_id}/messages`, is available to Claude Enterprise organizations and covers sessions on users' machines. Its transcripts never include thinking blocks. Tool definitions and MCP server configuration are not part of them either.

What she does receive is user prompts, assistant text, tool calls, and the text portions of tool results. A `tool_use` block has a `name` and an `input`, so the viewer can show which tools were actually called and with what arguments. The reasoning panel and the catalogue of configured tools have no data in this response and should be dropped.